Sailors ask a marina's chat assistant about berths and fuel dock hours, and it answers from the harbormaster's notes. The interface never displayed references, so the developer left them off. Now the assistant should also look up current regatta news online.

The notes are sent as `search_result` blocks, the Messages API content type for your own documents with a source and title. Citations on these blocks default to off, which is no longer allowed once the web search tool is enabled. A request containing both must have citations enabled on all of its `search_result` blocks:

```json
{
  "type": "search_result",
  "source": "https://example.com/marina/fuel-dock",
  "title": "Fuel Dock Hours",
  "content": [{ "type": "text", "text": "The fuel dock opens at 8 a.m." }],
  "citations": { "enabled": true }
}
```

Updating only some notes doesn't work, because mixed citation settings within one request produce an error. The developer should set the field wherever a block is built, whether it goes into a user message or a tool result.